**`startSharingExternalSource(source)`**

`startSharingExternalSource(source)` is a method of the share helper (`IZoomVideoSDKShareHelper`) in the Zoom Video SDK for Linux, and it injects a custom share source. It is a method call reached through `getShareHelper()`. That sets it apart from custom mic audio, custom video and the virtual speaker, which are assigned as fields of the session context.

```cpp
IZoomVideoSDKShareHelper* share = video_sdk_obj->getShareHelper();
IZoomVideoSDKShareSource* source = new MyShareSource();
share->startSharingExternalSource(source);
```